**Permission modes in Claude Code**

Claude Code's permission modes set how much oversight you keep while Claude works on a task. Pressing Shift + Tab cycles between them. The modes include Manual mode, where Claude asks before each file edit or command; Auto-accept mode, where file edits and common filesystem commands are approved automatically; and Auto mode, where routine permission prompts are dropped and a background safety check screens most actions.